**Can I start on my laptop browser and finish on my phone?**

*"I'm new to our company's Claude Team plan. If I kick something off on the web, am I stuck there? And does Claude need access to my computer?"*

You aren't stuck. In the unified Claude experience, which brings chat and Cowork together in one conversation, work moves across devices: a task started on the web can be picked up on desktop or mobile.

Access to your computer is optional. Longer tasks run in an Anthropic-managed cloud environment. If you want Claude to work with folders and applications on your own machine, you can link your computer through Claude Desktop, and Claude can then use those local folders and applications.